**Q: Am I right that the glossary template in the productivity plugin's memory-management skill has separate tables for nicknames and project codenames, not only acronyms?**

That's correct. The template for `memory/glossary.md`, the skill's full list of workplace shorthand, is organized into four tables: Acronyms, Internal Terms, Nicknames → Full Names, and Project Codenames. The Acronyms table has three columns, for term, meaning and context; a sample row lists OKR as Objectives & Key Results, used in quarterly planning. The other sample entries map "ship it" to "Deploy to production" under Internal Terms, "T" to the fictional Todd Martinez under nicknames, and "Horizon" to a new mobile app under codenames. Anthropic publishes the skill in the anthropics/knowledge-work-plugins repository.